The math-olympiad skill, from Anthropic's claude-plugins-official repository, has style conventions for contradiction proofs and for integer bounds in the proofs it writes up. A contradiction proof states its false assumption plainly, with "Suppose, for contradiction, that…", and flags the collision just as plainly, as in "We are led to the contradiction $0 > 0$." Integer bounds "earn the ceiling": if `d \ge n/k` and `d \in \mathbb{Z}`, the write-up gives `d \ge \lceil n/k \rceil`, which the skill calls "Free sharpness."